**Getting a redraw after a `Client` file fails**

A Claude Code mod may want its pane, or another render site (a spot in the interface where mods draw), to be drawn afresh once the separate file behind a `Client` element has failed. Claude Code performs that redraw on the condition that the mod handles the event reporting the failure. That event is `ui.fault`, and a mod can depend on it only when running on Claude Code v2.1.289 or a newer version.